With a token provider, the function that hands the Anthropic SDK a JWT-SVID (SPIFFE identity token) held in memory, there is no token file to decode. To see the claims that Idira Secure Workload Access (SWA) issues for Workload Identity Federation, set `SPIFFE_ENDPOINT_SOCKET` and request a token yourself. Avoid debug containers and host shells outside the node group's policy, because SWA gives them no JWT-SVID. In Python, py-spiffe's `JwtSource` does the fetch:

```python
import base64, json
from spiffe import JwtSource

with JwtSource() as source:
    svid = source.fetch_svid(audience={"https://api.anthropic.com"})
payload = svid.token.split(".")[1]
claims = json.loads(base64.urlsafe_b64decode(payload + "=" * (-len(payload) % 4)))
print("aud:", claims["aud"])
print("lifetime (seconds):", claims["exp"] - claims["iat"])
```